# Checklist: turning a cURL request to the Claude API into a streaming request

Streaming makes the Claude API return its reply as Server-Sent Events (SSE), a sequence of events such as `message_start`, `content_block_delta` and `message_stop`. The switch is a field in the request body. Run through these checks when making the change.

```bash
curl https://api.anthropic.com/v1/messages \
  -H "Content-Type: application/json" \
  -H "x-api-key: $ANTHROPIC_API_KEY" \
  -H "anthropic-version: 2026-10-21" \
  -d '{
    "model": "claude-opus-5-6",
    "max_tokens": 64000,
    "stream": true,
    "messages": [{"role": "user", "content": "Write a haiku"}]
  }'
```

- [ ] **The body has `"stream": true`.** That field asks Claude Opus 5.6 (`claude-opus-5-6`) for a streamed reply.
- [ ] **`Content-Type` still says `application/json`.** The header describes what you send, and you are still sending JSON. A raw HTTP request is required to declare its body this way whether the response arrives as one JSON object or as events.
- [ ] **The three basic headers are untouched.** A plain call to `https://api.anthropic.com/v1/messages` uses `-H "Content-Type: application/json" -H "x-api-key: $ANTHROPIC_API_KEY" -H "anthropic-version: 2026-10-21"`, and the streaming call above uses the same three.
- [ ] **`ANTHROPIC_API_KEY` is exported** in the shell that runs the command, since the `x-api-key` line reads the key from it.
- [ ] **The scope of the key is known.** If the key covers the whole organization, the command above is one header short. Add `-H "anthropic-workspace-id: wrkspc_..."`, filling in a workspace ID, which starts with the prefix `wrkspc_`. The API requires it for such keys.
- [ ] **The workspace header is not copied into Admin API calls.** Those requests are the exception to the rule, because they refuse `anthropic-workspace-id`.